A cookware brand's content producer has three photos for a kitchen demo: the pan, the presenter and the kitchen itself. He wants all three to show up faithfully in the video.

The QuickDesign CLI skill gives Claude a fixed pattern for UGC video with Seedance 2.0 R2V, the reference-to-video model. Each photo is passed as its own `--reference-image`, and the prompt refers to them by label: `@Image1` for the product, `@Image2` for the avatar (the on-screen creator), and `@Image3` for the scene. The labels carry the appearance, so the prose describes only the action and the quoted speech. Had he left out the room, Claude would ask about it. For settings like a kitchen scene, a bathroom mirror selfie or an office desk POV, the skill has Claude ask whether the user has a reference photo of the actual room.